An IT administrator at a furniture showroom receives finished code from a contractor for signing wall-mounted screens in to Zoom. She asks whether anything has to be switched on for the app before testing. It does: Zoom's Device Authorization Flow must be enabled in the app's settings through the "Use App on Device" feature flag. The Zoom plugin's OAuth flows guide, in the anthropics/knowledge-work-plugins repository, lists this among its warnings for the flow.

The Device Authorization Flow is the OAuth flow for hardware without a browser, such as smart TVs, kiosks and IoT devices, where the user approves access on a separate phone or computer. The contractor's code handles requesting a device code, showing the user code and polling for a token, while the "Use App on Device" flag is set separately in the app's settings.